# Design note: how the deletion period treats a Cowork project

**Scope.** An organization that deploys Claude Desktop with its own model provider can set a period after which the app deletes old chats and tasks. This note covers how that period applies to Cowork projects.

**The clock runs on the project.** A project's chats and tasks stay until nobody has used the project for the full period. Claude Desktop then deletes them, along with the files that Claude saved in them outside your folders. The project survives with its other files, its instructions, and its memory.

**Pending work holds off deletion.** A scheduled task that is on keeps the project's chats and tasks, unless the organization has turned off scheduled tasks. A reminder that is still to come in one of the project's tasks or threads has the same effect. The scheduled task's own past runs follow a different rule: they are deleted one by one, according to their age, unless the project coordinator is on and can run on your computer.

**Artifacts have their own rules.** Artifacts that Claude made in a task stay. A chat's artifacts stay if you used them within the period. A chat's artifacts also get up to 30 days longer in these situations:

- A scheduled task's run is overdue or still going.
- The last run of a scheduled task that is on failed, or started without one of its folders.

A task in a paused project doesn't give this extension.